**Atlassian Document Format (ADF)**

Atlassian Document Format, or ADF, is the JSON tree that Jira Cloud's v3 REST API uses for an issue's `description` and for comment bodies. Its root is a `doc` node with `"version": 1` and a `content` array. Block nodes such as `paragraph` contain `text` nodes, and a text node's `marks` array carries its formatting. The jira-api skill in Anthropic's claude-tag-plugins repository illustrates this with a `strong` mark for bold text:

```json
{"type": "doc", "version": 1, "content": [
  {"type": "paragraph", "content": [
    {"type": "text", "text": "Plain text "},
    {"type": "text", "text": "bold", "marks": [{"type": "strong"}]}
  ]}
]}
```